`antwork-calendar` is the skill in the Antwork plugin for Claude that plans a content calendar and batch-schedules it through Antwork. It fills a week or a month with posts across accounts, and it spaces those posts at the preferred times of the workspace.